Scripts need a way past anything interactive that is added to `ant`, the official CLI for the Claude Platform. When a change introduces a prompt, a full-screen view or a browser launch, it must offer either a flag that skips it or an error naming the alternative. If it offers neither, the reviewer marks it Important, following the repository-specific rules in REVIEW.md of anthropics/anthropic-cli.